A heating-and-cooling contractor's quoting tool uses an agent to look up current part prices, and the developer is building a spreadsheet to predict what one quote costs. The sheet has a single column so far, for tokens.

Claude Managed Agents (beta) needs three columns. A session's list cost, the running total that a session budget is checked against, adds up these items at public list rates:

- Running time costs $0.08 USD per hour.
- Web searches cost $10 USD per 1,000 searches.
- Model tokens are priced at the list price of each model that served them.

Suppose a large commercial quote runs for three hours and makes 200 searches. Time contributes $0.24 and searches contribute $2.00, so $2.24 has accrued before any tokens are counted. A cap sized from tokens alone would pause that session early.